**The setup script time budget in Claude Code cloud environments**

The setup script of a Claude Code cloud environment has a time budget of roughly five minutes for building the environment cache. A script that exceeds it tends to show up in two ways: new cloud sessions stall on the setup script step, or they fail with a generic container error before the script finishes. With either symptom, an overlong script is the likely cause, though not a certain one. The fix is to trim the script until it reliably finishes in under five minutes.